Every week, Diego, a QA engineer, leaves comments on Model Context Protocol (MCP) issues such as "this duplicates another report" and "this change looks good to me", then waits for someone with access to act on them.

The Member role on the MCP Contributor Ladder would give him more direct tools. A Member is an established, active contributor with at least 2-3 months of participation. Members get GitHub organization membership with triage rights. They can be assigned issues and pull requests, and they can use review commands such as:

```
/lgtm
```

Members can also open pull requests on the specification repository, and they are eligible to serve as WG Lead (working group) or IG Facilitator (interest group). Merge rights in an area are a privilege of the next role, Maintainer.